**Q: I assumed a proposed rule with a comment deadline next week would show up under "Due in <30 days" in the regulatory-legal gap report. Correct?**

No. The gap-surfacer skill in Anthropic's claude-for-legal repository puts `watch` and `comment-decision` entries in their own forward-looking section, 👀 Watch items. These are pre-rule items such as ANPRs, NPRMs and RFIs: `watch` marks a rule that isn't final yet, and `comment-decision` marks a pending choice about whether to file a comment. The skill says they are not compliance gaps, and it surfaces them separately so that the overdue and due-soon bands contain only real compliance deadlines. The Watch items table lists each item's ID, description, type, comment deadline and owner.